Four parts make up an interview plan when Claude builds one with the human-resources plugin from anthropics/knowledge-work-plugins. Role competencies name what the role requires, a question bank supplies questions for each competency, a scorecard rates each competency, and a debrief template lets interviewers share findings and decide. The skill that lists these components is interview-prep.